The BiggerPockets plugin for Claude is connected by signing in with a BiggerPockets account. What a user can do afterward depends on membership level. Content search, which covers BiggerPockets' forum discussions and blog articles, works for all members. The real estate deal calculators, such as the buy-and-hold rental and fix-and-flip calculators, need either BiggerPockets Pro or an active free Pro trial.